`webhooks.unwrap`, found under `client.beta` in the Anthropic Python and TypeScript SDKs, verifies a webhook delivery and parses it into an event. A service that wakes a Claude Managed Agents self-hosted worker calls it before draining any work.

Python:

```python
event = client.beta.webhooks.unwrap(raw.decode(), headers=headers)
```

TypeScript:

```typescript
client.beta.webhooks.unwrap(body, {headers})
```

The Python form decodes the raw request bytes and takes the headers as a keyword argument. No signing key appears in that call because the Python client reads it from the `ANTHROPIC_WEBHOOK_SIGNING_KEY` environment variable.